# How to diagnose failed deliveries to an `anthropic_telemetry_destination`

In the Anthropic Terraform provider, `anthropic_telemetry_destination` is an OpenTelemetry destination, an OTLP/HTTP endpoint that receives workspace spans. These steps use its read-only attributes to find out why spans are not arriving.

1. **Read `delivery_health.traces`.** It holds the latest span delivery results in `last_error`, `last_error_at` and `last_success_at`. A null `last_success_at` means no delivery has succeeded yet. Null values in `last_error` and `last_error_at` mean none has failed yet.

2. **Compare the timestamps.** An error message does not prove that deliveries are still failing, because a later success does not clear `last_error` or `last_error_at`. Those two fields always change together. When `last_success_at` is later than `last_error_at`, a delivery has gone through since that failure.

3. **Interpret the message.** Examples of `last_error` are `temporary DNS failure`, `TLS failure`, `timeout`, `connection failure`, `invalid address`, `HTTP error (status 503)` and `redirect (status 301)`. The text `invalid address` covers two cases: a hostname that doesn't exist, and an address that isn't publicly routable. Do not expect the endpoint's response body, a header value, a network address or TLS details, since the message never contains them.

4. **Check `state`.** This attribute tells you whether the destination receives deliveries. Terraform does not change it.

5. **Re-enable a destination that the API disabled.** Use the Console or the API. The alternative, `terraform apply -replace`, also ends with an enabled destination, but it deletes the existing destination before creating the new one. If the API refuses the new destination, export stops.